**Q: Our contact center already reports CSAT and handle time for human agents. What should those two look like for a Claude chatbot?**

For the customer satisfaction (CSAT) score, which measures how satisfied customers are with their chatbot interaction, aim for 4 out of 5 or higher. It is usually gathered through post-interaction surveys.

Average handle time (AHT), the average time the chatbot takes to resolve an inquiry, has a relative target instead of a fixed number. Generally, aim for a lower AHT than your human agents achieve, so the figures you already report serve as the baseline. Keep in mind that AHT varies widely with the complexity of the issues being handled. Both metrics evaluate the business impact of employing Claude for support, as opposed to its performance on individual tasks.